Compare what a local Model Context Protocol (MCP) server does with how much of the filesystem it requests. If the task is narrow and the requested root directory is broad, do not simply accept the request. Either point the server at a narrower directory or replace it with another server. A mismatch like this between job and access means that the MCP server is overreaching.